What should be on hand before sitting down to register an encryption key with Claude? The founder of a houseplant-diagnosis app wants to finish in one sitting.

For a customer-managed encryption key (CMEK) in Google Cloud KMS, **Add key** asks for the following on Claude Platform and on Claude Enterprise:

1. A **Display name**.
2. The provider, **Google Cloud KMS**. Claude Platform doesn't always ask for it, so select it if the dialog box does.
3. The key's full resource name, pasted into **Key resource name**:

```text
projects/<your-project-id>/locations/<region>/keyRings/<your-keyring-name>/cryptoKeys/<your-key-name>
```

The dialog box also displays an **Organization label**. Confirm that the key carries that label, and only then click **Add**. On Claude Enterprise that add is irreversible: the key can't later be removed from the organization or replaced.